# Worked example: tidying three classic projects in Claude

Dana's project list in Claude has grown long, and she wants to clear out three classic projects. Deleting a project permanently removes it along with its chats, files, and instructions, so she considers each one separately.

**"Spring newsletter."** The issue has gone out, but Dana expects to reuse the project instructions next year. Because she might need the project again, she archives it instead of deleting it. Archiving declutters her list while preserving the project knowledge, and she can unarchive it when the next issue comes around.

**"Research notes."** Dana upgraded this project earlier, and the original now looks like a duplicate of the new project. She leaves the original in place. If she deleted it, its chats would be permanently deleted and would also disappear from the new project, where she still reads them.

**"Test run."** She made this project to try out instructions and never upgraded or archived it. Nothing in it is worth keeping, so she deletes it from the "Projects" page:

1. She locates "Test run" on the page.
2. She clicks the three dots ("..." button) in the project's upper right corner.
3. She picks "Delete" from the menu.
4. A pop-up asks for confirmation, and she clicks "Yes, delete."

"Test run" is now gone for good, with no way to restore it. "Spring newsletter" can be found in the archived projects tab on the Projects page, and the "Research notes" chats remain available because the original still exists.